**Graphical abstracts with the BioRender connector in Claude**

*The journal wants a graphical abstract. I have the paper written but no idea what to feed Claude. Do I need a sketch first?*

A sketch isn't needed to get suggestions. With the BioRender connector in Claude, you can supply the text of your paper's key findings and receive template and icon suggestions for journal figures and graphical abstracts. An example request reads:

"I need to create a graphical abstract about CRISPR-Cas9 gene editing in plant cells. I want to show the Cas9 protein, guide RNA, DNA double-strand break, and the DNA repair process. Can you find me templates for CRISPR mechanisms and plant cell structures?"

That prompt names the topic, the elements to show and the templates wanted. You need an active BioRender account connected to Claude.